**From the documents you have to a chunking strategy**

The kind of content determines how to split it for RAG (Retrieval Augmented Generation) on the Claude API. If the formatting is under your control, internal company reports being one case, the best results come from cutting at headers and sections, which is structure-based chunking. Most text documents are served well by grouping sentences, the middle ground called sentence-based chunking. Code, or any other content type, can fall back on equal-length pieces, the most reliable option, known as size-based chunking.